**Background processes and agent pauses**

Background processes in a session on a self-hosted Claude Managed Agents server run until the session's container or pod ends, so they can continue after the agent is paused. Where a worker runs outside a container or pod, the processes can keep running even after that worker ends. The action to take is to stop the sandbox.